frontend-design is both an official Claude Code plugin and the skill that the plugin provides. The skill is best for creating polished UI components. The skills reference of the claude-automation-recommender skill, in the claude-code-setup plugin, states its value this way: "Creates distinctive, high-quality UI instead of generic AI aesthetics." As an official plugin, it is installed through `/plugin install`.